**Q: Did Anthropic change anything about Claude's web search when Opus 4.6 and Sonnet 4.6 came out?**

A: Yes. On February 17, 2026, alongside Claude Opus 4.6 and Sonnet 4.6, Anthropic released new versions of its web search and web fetch tools. The addition is called dynamic filtering. During a web search, Claude natively writes code and executes it to filter the results before they reach the context window, the text the model actually reasons over. Anthropic described two benefits for these models: better accuracy and better token efficiency, since irrelevant material is removed before the model has to read it.